Agent teams in Claude Code, an experimental feature that is disabled by default, have no hard limit on the number of teammates. A teammate is a Claude Code instance that works independently under a lead session. Three practical constraints still apply. Token costs scale linearly, because every teammate has its own context window and consumes tokens independently. Coordination overhead increases, since more teammates bring more communication, more task coordination and more potential for conflicts. Returns also diminish: beyond a certain point, additional teammates don't speed up the work proportionally.